**Two `state` values, two codes, and I'm lost. Which ones go back to Claude when connector sign-up finishes?**

Use Claude's `state` and your code. Claude's request is the authorization request that Claude sent to your server at the start, and your authorization server completes it by redirecting to that request's `redirect_uri` with an authorization code that you issue and the `state` that Claude supplied. The `state` you sent to `auth.claude.com` belongs to your separate sign-in request. Do this only if you saved Claude's request less than 30 minutes ago. Once more than 30 minutes have passed, Claude refuses the redirect, so ask the person to connect again from Claude. Signing in with Claude is in beta, and parameters can change.